**HTML file preview: links in files on your computer**

The HTML file preview in Claude Desktop has a condition for files that are in a folder on your computer: a link does nothing if the text of the file doesn't contain its address. One example is a script in the file that makes the address when you click. This concerns links you click yourself in a file that Claude wrote. It describes the latest version and also applies if your organization deploys Claude Desktop with its own model provider.